Halfway through a large reformatting job with Claude for M365, Excel shut down on Oren, a lab manager, before he had saved. He is wondering whether his morning's edits are gone and how to pick up the task.

When Office closes during a Claude for M365 request, Oren should reopen the file and look for the Document Recovery pane. In Excel he has a second route as well: File, Info, Manage Document, Recover Unsaved Workbooks. Once his work is back, he starts a new chat in the Claude pane and makes a smaller request than the one that was running when Excel closed, for example reformatting one sheet rather than the whole workbook.